The `ai-readiness` command in the private-equity plugin of Anthropic's anthropics/financial-services repository accepts one of two kinds of argument: a path to a folder of quarterly materials, or a list of company names. The `argument-hint` field in the command file's front matter shows both options:

```yaml
argument-hint: "[path to quarterly materials folder, or company names]"
```

When a folder or company list is supplied, the command directs Claude to use it for the AI opportunity scan. When neither is supplied, Claude is told to ask which companies to include and to request their latest quarterly materials.